# Thinking blocks across a Claude Fable 5.2 conversation

Adaptive thinking is always on for Claude Fable 5.2 (`claude-fable-5-2`), so Messages API responses can carry `thinking` blocks. Four rules determine whether those blocks remain usable later in a conversation.

The first concerns the blocks themselves. An application returns them unchanged on every turn, and empty blocks are no exception. In a tool-use loop, they go back together with the tool results.

The content that precedes a block matters as well. Editing earlier messages, rebuilding `system` or `tools`, or compacting on the client between requests invalidates the thinking blocks that follow the change. Sending such a block to Claude Fable 5.2 produces a 400 error, unless `prefix_mismatch_behavior` is `"drop_block"`, in which case the API drops it. Code that assembles its own `messages` array should therefore only append to the history. It should be tested against `claude-fable-5-2`, with every `prefix_binding_mismatch` entry fixed.

A third rule depends on which model reads the history. Claude Fable 5.2 can read Claude Opus 5's blocks, but Claude Opus 5 can't read Claude Fable 5.2's. When a router or fallback hands a conversation from Claude Fable 5.2 to Claude Opus 5, the turns after the handover proceed without Claude Fable 5.2's reasoning. The request succeeds, and the dropped blocks aren't billed.

The last rule ties blocks to accounts. If a request contains Claude Fable 5.2 thinking blocks that another account produced, the API drops them. A stored conversation should be replayed through the account that produced it, or through an account linked to that one.